**Avoiding overload when adding Claude Enterprise features**

Teams gain confidence with Claude when capabilities reach them step by step. An organization might begin with Projects, Artifacts and Connectors, the core features. Enterprise Search and Research, the intelligence features, would come second, followed by the integrations Claude Code and Skills. Scheduled tasks and custom connectors, grouped as automation, would come last. Connectors therefore appear in the first stage while custom connectors wait for the final one. Anthropic proposes this staged order for Claude Enterprise under Feature Rollout & Governance.